The mail vendor's setup sheet listed several ports, and a developer building a tutoring marketplace picked the one labeled as secure, 465. She wants her self-hosted Claude Managed Agents server to email the team when risk detection, which reviews agent sessions, finds new high-risk ones in a daily check. The server log instead contains this text:

```
mail.port: 465 is a port for TLS from the first byte
```

The message objects to the port number: 465 expects an encrypted connection from the very start. The fix is to set `mail.port` to `587` and then restart the server. The `check-mail` command shows mail errors such as this one too, so she has a second place to read the message.